**To back out of a CA replacement, I'd just have the Owner revoke the new CA so the tunnel falls back to the old one. Right?**

Revoking first breaks things: requests fail immediately on every install that still uses the revoked certificate authority (CA). On a Claude Enterprise MCP tunnel with your own CA and key, going back is possible only while the old CA is active and has more than 90 days left, and you redo the issue and check steps with it.

On Helm, set `certificates.caSecret` to the old Secret name, run setup again, and verify against the old `ca.crt`. On Docker Compose, repeat both steps with the old CA's files, including the copy to each added host.

Finish before anyone revokes the new CA, and don't revoke the old one. Then revoke the unused certificate and, on Helm, delete the new Secret.